**Telling the Claude API whose role to change, and where**

A role change has to identify a person and the Workspace in which the role applies. With the Claude API's beta Update Workspace Member endpoint, both identifiers go into the URL as string values. The segment after `workspaces/` holds the Workspace's ID and is the path parameter `workspace_id`. The segment after `members/` holds the User's ID and is the path parameter `user_id`.

```
https://api.anthropic.com/v1/organizations/workspaces/$WORKSPACE_ID/members/$USER_ID
```